**Claude Opus 5.5, Opus 5, and Sonnet 5.6 compared as starting models**

Claude Opus 5.5 and Claude Opus 5 leave thinking blocks, Claude's reasoning from earlier turns, that stay usable on Claude Sonnet 5.6, Opus 5.6, Fable 5.2, Mythos 5.2, Fable 5.1, and Mythos 5.1. Claude Sonnet 5.5 and Claude Haiku 5.5 can't use them. Claude Sonnet 5.6 is far more restricted as a starting point: apart from itself, only Claude Opus 5.6 reads its blocks. Unreadable blocks are dropped for that request and never cause an error.